Stepping down, as a method for lowering Claude model cost, starts with effort and only then touches the model. Sweep effort on the current model. If `low` passes the eval, drop one model tier, reset effort to that tier's default, and sweep downward again, one notch at a time against the eval. Avoid a hardcoded level, because the default and the supported range vary by model. A tier without `effort` support is evaluated at its single default only. When no cheaper tier exists, the lever is exhausted.